A chat bot for a dental-supply distributor answers "show me our jobs" by listing Claude message batches, meaning requests grouped for batch processing. The bot must keep responding to other users while that list loads, however many pages it spans.

The asynchronous client of the Anthropic Java SDK handles this. `client.async().messages().batches().list()` returns a `CompletableFuture<BatchListPageAsync>`. On that page, `autoPager()` fetches further pages as needed and returns an `AsyncStreamResponse`, whose items are received by calling `subscribe`:

```java
CompletableFuture<BatchListPageAsync> pageFuture =
    client.async().messages().batches().list();

pageFuture.thenAccept(page -> page.autoPager().subscribe(batch -> {
    IO.println(batch);
}));
```

The lambda runs for each batch, so the bot's posting logic goes where the print statement is. This simple form doesn't handle errors or completion. For those, the bot can subscribe with an `AsyncStreamResponse.Handler<>` or chain `onCompleteFuture()`.